**Handoff Note: Finishing the Compliance API Sandbox Setup**

You are taking over the sandbox for our Compliance API integration, so here is the plan and what to verify.

My first idea was a standalone Claude Console test organization. An organization admin can enable the Compliance API there when the organization is eligible. Ours is not: `platform.claude.com/data-controls/compliance` loads without a **Compliance API** section. A page-not-found error at that address would mean the same thing. Test organizations go through the same enablement process as production ones.

The full sandbox has three steps:

1. Ask our Anthropic representative to provision a Claude Enterprise sandbox organization. On a Claude Enterprise organization that already exists, the primary owner can enable the Compliance API directly in claude.ai.
2. Create a Claude Console organization yourself at `platform.claude.com`, using the same email address.
3. Have the primary owner of the Claude Enterprise organization sign in to claude.ai, open **Organization settings**, go to the Organization and access page, and link the two through **Merge organizations**.

Before step 3, confirm that the Claude Enterprise organization has a parent organization and a verified domain, because **Merge organizations** appears only with both. Domain verification is the **Verify your domain(s)** step in single sign-on setup. A hybrid deployment, or a parent enrolled in Centralized Management, hides the option.

After linking, the two organizations sit under one Claude Enterprise parent. Organizations under a parent share identity, SSO, and SCIM, but each keeps separate billing, members, projects, and API keys. A parent can hold many claude.ai and Claude Console organizations, and one key can list them through the Compliance API.